Signing in to the Claude API's `ant` CLI from a remote host raises a practical problem: the normal sign-in is an OAuth flow with the Claude Console, and it runs in a browser. Where no local browser exists, the CLI can print the authorize URL instead. You then copy the code that comes back and enter it at the terminal. The flag for this is `--no-browser`:

```bash
ant auth login --no-browser
```

With a browser available, plain `ant auth login` is enough. Either way, the credentials end up under `$ANTHROPIC_CONFIG_DIR`.